A weekly summary at a museum consortium lists "no problems found" for any security control that today's results fail to mention. It also counts unevaluated controls as evidence that a sign-off disappeared. Both shortcuts mislead its readers.

The Security posture daily check, run against the Claude Platform Compliance API, sets these cases aside before comparing. When a stored attestation activity's control has no entry in the Security posture endpoint's response, there is nothing to compare: report the control as not in the response, and never as Passed (`passed`).

Entries that are present but have the `status` `descriptive`, `not_applicable`, or `not_evaluated` are skipped. `not_evaluated` has one more effect: a run on which a control shows it does not count for that control. The consortium's summary therefore needs a "not in the response" label, plus a skip for those three statuses ahead of any verdict.